You can see what a Claude Code plugin release would do before any tag exists. Claude Code reports which plugin it found, which version it read and from which file, which marketplace entry matches (if one does), what the tag would be called, and the `git tag` and `git push` commands it would run. To get that report with nothing tagged, pass `--dry-run` to `claude plugin tag`.

```bash
claude plugin tag plugins/formatter --dry-run
```